**How far back can I go when sorting remote sessions by last update?**

*Q: My poller against the Claude Compliance API works nicely, so I figured I'd reuse it for a backfill and set `updated_at.gte` to three months ago. It failed on page one. Is there a window?*

Yes, 30 days. With `order_by=updated_at` on `GET /v1/compliance/apps/sessions/remote`, the `updated_at.gte` or `updated_at.gt` bound on the first page must fall within the last 30 days. An older bound returns a 400 `invalid_request_error`:

```text
With order_by=updated_at, updated_at.gte or updated_at.gt must be within the last 30 days. To read older sessions, use order_by=created_at.
```

For the backfill, list in the default order, `order_by=created_at`. Remove the `updated_at` filter as well, since it works only with `order_by=updated_at`.